"Send me the Google Cloud project," a developer at a home-repair marketplace wrote, and the cloud team replied with only the readable ID, `acme-claude-storage`. Anthropic refused the bucket registration that used it.

Setting up customer-owned storage on Google Cloud, an Enterprise Frontier Safeguards (beta) feature that keeps Sealed Safety Data in your own bucket, requires two identifiers, so the developer should ask for both.

- **Registering with the Admin API:** `provider_config.project_number` takes the project's number as a string, such as `"123456789012"`. A project ID is refused in this field.
- **Downloading the Terraform file from the Claude Console:** you enter the project ID.
- **Applying the file:** `terraform apply` receives each one in its own variable, alongside the others:

```bash
-var "project_id=acme-claude-storage" \
-var "project_number=123456789012" \
```